**I've shortlisted Claude Fable 5.2 and Claude Opus 5.6. Do they have different platform gaps for preserved thinking?**

Their gaps are identical. Both models are missing from the preserved thinking lists of two platforms: Amazon Bedrock (the offering distinct from bedrock-runtime) and Microsoft Foundry (hosted on Azure).

Everywhere else, both are listed: the Claude API, Amazon Bedrock (bedrock-runtime), Claude Platform on AWS, Claude Models on Google Cloud in its Anthropic managed and Google managed forms, and Microsoft Foundry (hosted on Anthropic). On those platforms, preserved thinking determines whether each model can use the thinking blocks returned from earlier turns. Platform coverage of this feature won't separate the two candidates, but the exact Bedrock offering or Foundry hosting matters for both.